**What does "missing" look like in each SDK?**

*I'm documenting empty checks for the teams that consume our Claude cost reports in several languages.*

In the Usage and Cost Analytics API's beta reports by project and project tag (beta header `analytics-usage-cost-2026-08-24`), a missing project or missing tags is `null`, and these SDKs represent it with their own values:

| SDK | Missing `claude_project_id` | Missing `tags` |
| --- | --- | --- |
| Python | `None` | `None` |
| Ruby | `nil` | `nil` |
| Java | `Optional.empty()` | `Optional.empty()` |
| Go | `""` | `nil` |

Go needs a special note, since its two fields differ. Test `ClaudeProjectID` against the empty string `""`, and test `Tags` against `nil`.